While testing a desktop research app against a university's library service, Tomás sees that the service names two login servers instead of one. His code assumed a single entry, and he is waiting for the service to tell him which one it wants.

That signal is not the server's job. In the Model Context Protocol (MCP) specification 2026-07-28, an MCP server describes its authorization servers in a Protected Resource Metadata document (OAuth 2.0, RFC 9728), and that document can define multiple authorization servers in its `authorization_servers` field. The responsibility for selecting one lies with the MCP client.

Tomás therefore needs his MCP client to handle a list with more than one entry and to make the choice itself. The guidelines to follow for that selection are in RFC 9728 Section 7.6, titled "Authorization Servers".